A startup founder is building a specialized assistant for coaches who meet clients over Zoom, and he wants a quick test of whether an agent-tooling approach fits. The "APIs vs MCP Routing" guide in the partner-built Zoom plugin, in Anthropic's knowledge-work-plugins repository, includes an MCP fit checklist. MCP is the route where an AI agent chooses tools according to context. The checklist says to use the `zoom-mcp` skill when you are:

- Building custom tools for AI models.
- Creating data integration services for AI assistants.
- Developing specialized assistants that need tool discovery.
- Extending AI capabilities with external services via MCP.
- Building enterprise AI solutions that need interoperable agent tooling.

If his assistant needs to discover tools, it matches the third item and is routed to `zoom-mcp`, since the guide rates Zoom MCP best for AI-driven tool-based workflows.